A jump in sales call review coverage from 5–10% under manual review to 100% under automated review is a headline result in one of Anthropic's customer case studies. Alongside full coverage came structured coaching briefs, produced for each conversation. The company reporting this result is OpusClip, an AI video clipping platform whose B2B revenue team achieved it with Claude Code.